An internal approval form is nearly finished at a network-troubleshooting assistant that runs Claude through Amazon Bedrock. The form would let staff decide which clients qualify for no-retention handling. A colleague then points out that Anthropic told the company its customers apply to Anthropic directly.

That instruction changes the process. A company told that its end customers apply to Anthropic directly follows "Let end customers apply for zero data retention" in place of the standard process for offering zero data retention (ZDR).

On Amazon Bedrock, those end customers are eligible only after Anthropic approves them. The company doesn't check eligibility itself. It sends each end customer an enrollment link and then checks for approval. The developer can replace the form with tracking of two things per client: whether the link was sent and whether Anthropic approved. Companies that received no such instruction check their end customers' eligibility themselves.